Support tickets at a web-hosting company arrive with log files attached, and an agent runs shell commands to analyze them. The developer needs a few outside hosts reachable, yet fears that text planted in a log could talk the agent into uploading files to one of them.

The fear is reasonable. A cloud environment in Claude Managed Agents (beta) with `limited` networking permits any request to an allowed host, uploads included. (Go's module services are the exception and accept only some `GET` and `HEAD` requests.) Instructions hidden in untrusted input, known as prompt injection, could use that path to copy files out of the sandbox.

The `bash` tool's permission policy is one control for this. The agent toolset's default policy is `always_allow`, under which `bash` commands run without approval. Setting the `bash` policy to `always_ask` or `auto` reduces the risk. It works alongside a short `allowed_hosts` list that holds only the hosts the agent needs.